**Project tag keys and values are visible to the whole organization**

Project tags in Claude Enterprise label claude.ai projects with a tag key (a category such as `cost_code`) and a value (a code such as `CC-4410`). Both parts are visible to everyone in the organization. Sensitive information therefore doesn't belong in a tag key's name or in its values, including values added through the Admin API for project tags, which is in beta for eligible Claude Enterprise organizations.